# What the server must permit before an agent reaches outward

The API of a self-hosted Claude Managed Agents server matches Anthropic's hosted Managed Agents service, but several features also depend on how the server is configured. An agent definition that works on the hosted service can therefore need a server setting first. Four areas follow this pattern.

**Web tools.** An agent can search or fetch only after web tools are turned on for the server. Which web tools exist depends on the server's inference provider. The provider also affects some fields of an agent definition, where the model, system prompt and versions are set.

**MCP servers.** The server keeps an allowlist for MCP servers. Connecting an agent to an MCP server requires that server's host to be on the list. When the connection uses OAuth credentials, a second host is involved, namely the host of the token endpoint, and it must be added as well.

**Git repositories.** For an agent to work in a Git repository, the Git host must be allowed in the server's settings. This is a different step from the MCP allowlist, and one agent can need both. The example agent in the hosted guide to accessing GitHub is such a case: besides the Git host setting, it needs `api.githubcopilot.com` on the allowlist for MCP servers.

**Dynamic workflows.** In multiagent orchestration, where an agent hands work to other agents, the server's settings can limit dynamic workflows or turn them off entirely.

A developer who doesn't operate the server should find out how these four areas are configured before designing an agent around search, MCP tools, repositories or dynamic workflows.